**`create_sdk_mcp_server` and `createSdkMcpServer`**

`create_sdk_mcp_server` (Python) and `createSdkMcpServer` (TypeScript) wrap custom tools in an MCP server for the Claude Agent SDK. The server runs in-process inside your application, not as a separate process. To register the tools with Claude, pass the server to `mcpServers` in `query()`.

```typescript
import { query, tool, createSdkMcpServer } from "@anthropic-ai/claude-agent-sdk";
import { z } from "zod";

const double = tool("double", "Double a number", { value: z.number() }, async (args) => ({
  content: [{ type: "text", text: `${args.value * 2}` }]
}));

const mathServer = createSdkMcpServer({ name: "math", version: "1.0.0", tools: [double] });

for await (const message of query({
  prompt: "Double 21",
  options: { mcpServers: { math: mathServer }, allowedTools: ["mcp__math__double"] }
})) {
  console.log(message);
}
```